**The `role` and `content` keys in Anthropic API messages**

`role` and `content` are the two keys of each message in the list sent to the Anthropic API. In Python, a message is a dictionary where `role` identifies who is speaking and `content` holds the text. The value `"user"` marks the user's messages, and `"assistant"` marks Claude's earlier replies. With `text` standing for the message's wording, the two forms are:

```python
{"role": "user", "content": text}
{"role": "assistant", "content": text}
```